**Simple requests, too much reasoning. Just disable thinking?**

Try lower effort first. Effort is the Claude API setting for how readily and how deeply Claude thinks before answering, and reducing it is a better opening move than shutting thinking off.

Disabling is also not widely available. Only a few Claude models allow it. In the Messages API, `thinking: {"type": "disabled"}` turns thinking off solely on models that accept that value, so you can't count on it for whichever model you pick. In Managed Agents, thinking is always on, and you tune it by setting effort on the agent's model.